Underwriters, actuaries, product teams and other insurance professionals are the intended users of one Verisk plugin in the Claude marketplace. It was designed with those roles in mind, and it gives authorized customers a conversational way to use select Verisk underwriting content, insights, workflows and functionality within Claude. That plugin is called Verisk Underwriting Intelligence.